**`/logout`, `/copy` and `/tasks` in the VS Code extension**

`/logout`, `/copy` and `/tasks` became typed commands in the Claude Code VS Code extension with version 2.1.277 (September 18, 2026). `/logout` joined the typed command menu alongside a new Sign out row in the panel menu. `/copy` came with a Copy response button on responses. `/tasks` opened the agent map, which began listing background shells and other running tasks, each with a Stop.